Testers of Luca's spoken recipe helper keep complaining that nothing happens for a beat after they ask a question. His Python code calls `messages.create` and shows nothing until Claude's entire reply has come back.

Claude's streaming API, `messages.stream` in the Anthropic Python SDK, fits a voice assistant better because the first tokens arrive much sooner, which cuts perceived latency. The Claude Cookbook's ElevenLabs voice assistant notebook measured both approaches with `claude-haiku-5-5`, `max_tokens=1000` and `output_config={"effort": "low"}` on the prompt "Hello, Claude." In that sample run, the non-streamed reply took 1.03 seconds, while the first streamed token appeared after 0.71 seconds, a reduction of 30.71%, or about 31%.

Luca can switch by passing the same arguments to `messages.stream` in a `with` block and iterating over `stream.text_stream`. The comparison is time to first token against time to the full reply.